Filmmakers who try to submit to a short-film festival with their Claude accounts get bounced back to the login screen. The portal's authentication library refuses the token, and the developer is about to start changing options at random.

One comparison narrows it down. In Sign in with Claude (beta), the ID token's header has an `alg` value that names the signing algorithm. She reads it and compares it with the algorithm that her library expects. If the two differ, or if an app has no library at all, the fix is the first of these approaches that fits:

1. Set the library or service to ES256, if it expects RS256 but can verify ES256.
2. Switch the app to RS256 in the Claude Console, if it can't verify ES256.
3. Verify the signature by hand, if no library selects the key.